An office-space marketplace prompts with "Summarize this sublease" and then trims chatty opening sentences by hand. Reviewers also can't tell whether a missing parking clause was skipped or never existed.

Anthropic's example prompt, used with Claude Opus 5.6, spells out the structure. It joins the wanted details with newlines, requests bullets under an XML header per section, shows a sample, covers absent information, forbids an introduction and ends with the document. In this Python code, `details_to_extract` is a list of strings and `text` is the agreement:

```python
details_to_extract_str = "\n".join(details_to_extract)

prompt = f"""Summarize the following sublease agreement. Focus on these key aspects:

{details_to_extract_str}

Provide the summary in bullet points nested within the XML header for each section. For example:

<parties involved>
- Sublessor: [Name]
// Add more details as needed
</parties involved>

If any information is not explicitly stated in the document, note it as "Not specified". Do not preamble.

Sublease agreement text:
{text}
"""
```

Under these instructions, an unstated parking term is to be marked "Not specified".